Claude Opus 4.7 and later models can split the same text into up to about 35 percent more tokens than earlier Claude models. The figure is an upper bound and not a fixed increase for every text. It shows why a token count in the Claude API belongs to one model: a number that `client.messages.count_tokens()` returned for an earlier model may understate the size of the same request on Claude Opus 4.7 or a later model.